Network egress to Claude Code's required domains remains necessary even after an organization puts a proxy in front of its model provider. Claude Code itself contacts Anthropic directly for version checks and downloads, and that traffic takes a separate path. What the proxy, known as a gateway, routes is Claude Code's model API requests.